TypeScript types for the Canopy app's API are inferred from Zod schemas with `z.infer<>` and collected in `types.ts`; writing them by hand is ruled out. The schemas live under `src/schemas/` as `common.ts`, `project.ts`, `issue.ts`, `sprint.ts`, `board.ts`, `comment.ts` and `search.ts`, while `endpoints.ts` maps the routes with their typed requests and responses. All of these files belong to a package that has `zod` as a dependency and is named `@canopy/shared` in the Canopy build plan, part of Anthropic's archived riv2025-long-horizon-coding-agent-demo repository.